**The `pivot.claude.ai` redirect during Office add-in sign-in**

`pivot.claude.ai` hosts the page where the browser lands when an identity provider redirects it during three flows in Claude's Office add-ins: Google sign-in for Vertex AI, MCP (Model Context Protocol) connector authorization, and Microsoft admin consent. The redirect does not mean that access tokens for the cloud provider, the connector or the mailbox pass through Anthropic's servers; they do not. Signing in to the add-ins with a Claude account is a separate case and involves no redirect.